The EUDR compliance plugin in the Claude marketplace, which deals with the EU Deforestation Regulation, carries a warning in its listing: "Some tools do more than read". One case concerns the signed Annex II Due Diligence Statement that the plugin prepares. Preparing a statement has two side effects named in the listing: it spends credits, and it publishes a share link that lasts 7 days.